**Our LLM gateway setup has `CLAUDE_CODE_DISABLE_EXPERIMENTAL_BETAS` set. I assume that means Claude Code's auto mode can't use its server-side check at all. Correct?**

No, not since Claude Code 2.1.319. Behind an LLM gateway, the following setting turns on auto mode's server-side check of tool calls even when `CLAUDE_CODE_DISABLE_EXPERIMENTAL_BETAS` is set:

```bash
CLAUDE_CODE_AUTO_MODE_SERVER=1
```

One condition depends on where the betas variable comes from. If your managed settings are what set `CLAUDE_CODE_DISABLE_EXPERIMENTAL_BETAS`, then those same managed settings must also set `CLAUDE_CODE_AUTO_MODE_SERVER` to `1`. In that case the fix belongs in the managed settings, so whoever maintains them has to add it.